**Q: When initiating-coverage profiles management, I figured only the CEO is mandatory and the rest are optional picks. Correct?**

Not quite, because the CFO is mandatory too. Step 3 (Management Research) of the company research workflow in the initiating-coverage skill, in the equity-research plugin of Anthropic's anthropics/financial-services repository, covers 3-4 key executives. The CEO and the CFO are each marked "always required," and the list calls for two additional leaders drawn from the COO, CTO or other C-suite roles. For each person, the workflow finds the LinkedIn profile, reviews the DEF 14A proxy statement for background, searches for press interviews and notes tenure at the company.